`type: 'custom'` in an agent's `tools` array declares a custom tool in Claude Managed Agents. For a call that runs on your host, the declaration holds a `name` and an `input_schema` describing the arguments, and no credentials. This TypeScript example declares a tool for Linear GraphQL requests, whose schema would cover the query and its variables:

```ts
tools: [{ type: 'custom', name: 'linear_graphql', input_schema: { /* query, vars */ } }]
```

The key stays with the orchestrator, the process that reads the session's event stream and executes the call.